Teams that want to view and run their whole incident.io workspace from Claude, instead of moving between separate tools, can use the incident.io connector. Its Claude marketplace entry on claude.com describes the goal as staying on top of things "without the tab juggling", and the page offers an "Add to Claude" option for adding the connector.